A "tagged symbol" is the Anthropic Ruby SDK's substitute for a Sorbet `T::Enum` instance. The library can't provide `T::Enum` instances because it has no dependency on `sorbet-runtime`. Each enum constant is therefore a primitive at runtime, while `T.reveal_type` shows a type that combines the enum with `Symbol`. The service tier constant `AUTO`, whose value is `:auto`, illustrates both views.

```ruby
# :auto
puts(Anthropic::MessageCreateParams::ServiceTier::AUTO)

# Revealed type: `T.all(Anthropic::MessageCreateParams::ServiceTier, Symbol)`
T.reveal_type(Anthropic::MessageCreateParams::ServiceTier::AUTO)
```